A developer of a grant-application assistant has told the session what a finished result should look like and expects it to be evaluated. The agent has spent a long while gathering material through a big background job, and no evaluation has appeared. He wonders whether his setup was ignored.

In Claude Managed Agents (beta), that target is an outcome, defined with `user.define_outcome`, and the background job is a workflow run, an execution of a program the agent wrote to run many agents. When a session has a defined outcome, no evaluation starts while a run is open. That holds whether the run is running or idle. The turn in which the agent reads the run's result can start an evaluation.

His client should therefore watch for the run's `workflow_run.status_ended` and expect evaluation no earlier than the turn where the agent reads that result.